**I just picked up a guitar and some of these chords are killing my fingers. Someone mentioned a music plugin for Claude. What is it, and would it help a beginner like me?**

They probably meant Basic Music, a plugin listed in the Claude plugin marketplace on claude.com. It is made by system operator and carries the "Anthropic verified" label. For chords that are hard to finger, it offers chord shapes and easier chords with a capo, the clamp that fits across the neck of the instrument. The plugin's listing also names tunings, strums, a metronome for keeping time, and songs to play.